Satispay's rollout of Claude Code took 30 days from the decision to full coverage, and IT support handled it, according to Anthropic's case study. The Italian payment company distributed the tool to every engineering laptop through its managed device fleet. As a result, an engineer had Claude Code available on the first day of work, with nothing to configure.